**Q: Getting a 404 on `anthropic_beta_external_storage`. Why?**

One documented cause is that the feature isn't switched on for you. The API returns a 404 if Anthropic has not enabled External Storage for your organization. External Storage is the feature in which Anthropic writes inference data to a bucket in your organization's own cloud account, and enabling it is something Anthropic does for the organization.

Check the credential as well. In the Anthropic Terraform provider, `anthropic_beta_external_storage` needs an organization-level credential. Both conditions have to hold: External Storage enabled for the organization, and the provider running with an organization-level credential.